**Q: If Claude asks BlackRock Advisor Center for the holdings of a model our firm isn't entitled to, the call just errors out, doesn't it?**

It doesn't, according to the `portfolio-rebalance-review` skill in Anthropic's Claude for Financial Advisors plugin. The skill states that a holdings read on a model outside the firm's entitlement comes back empty rather than failing. The result has no holdings and a zero weight total, and its metadata looks like any other model's. For that reason the skill tells Claude to check that a target actually carries holdings before scoring against it. A silent zero target produces drift figures that are all wrong in the same direction.